`inference.credentials.exchange.params` and `inference.credentials.exchange.headers` add to the request that a self-hosted Claude Managed Agents server sends to the OAuth token endpoint under the `oauth_exchange` supplier. Both are maps that exist only in the settings file. `params` takes up to 16 extra request parameters. `headers` takes extra headers, with every value quoted. `inference.credentials.exchange.ca_file` is the path of a PEM file with the certificate authorities trusted for that endpoint.

```yaml
inference:
  credentials:
    exchange:
      params:
        <parameter-name>: "<value>"
      headers:
        X-Client-Version: "0042"
      ca_file: /path/to/token-endpoint-ca.pem
```